**Long coding sessions with background test runs: which kind of compaction can I use?**

Use compaction at a token threshold, the `compact_20260112` edit. It's supported with async tools on the Claude Messages API because it isn't the `compaction` parameter.

Compaction on demand isn't available. Once `messages` contains a running result (a `tool_result` with `status: "running"`) or a late result (a later `tool_result` for that same call), any request that sets `compaction` returns a 400 error. Waiting for the tests to finish won't help: the error still occurs after every call has ended, as long as those results are in `messages`. With the threshold edit, keep the messages before a `compaction` block if a call was still running at that block.